Plugin-dev's skill-development skill describes three layouts for a Claude Code plugin skill. A minimal skill is SKILL.md alone, good for simple knowledge with no complex resources. A standard skill adds `references/` and `examples/`; it is the recommended layout, good for most plugin skills with detailed documentation. A complete skill also adds `scripts/` and suits complex domains with validation utilities.

```
skill-name/
├── SKILL.md
├── references/
│   └── detailed-guide.md
└── examples/
    └── working-example.sh
```

The tree above shows the standard layout.